**Which number means which video quality in the Zoom Video SDK for Web**

A quality value of 4 in the Zoom Video SDK for Web stands for 1080P, the highest of five levels, while 0 stands for 90P, the lowest. Between them, 3 is 720P, 2 is 360P and 1 is 180P. The numbers are positions in a sequence and not pixel counts. In code, the levels are written `Video_1080P`, `Video_720P`, `Video_360P`, `Video_180P` and `Video_90P`, the members of the `VideoQuality` enum.

```typescript
VideoQuality.Video_1080P; // 4
VideoQuality.Video_720P;  // 3
VideoQuality.Video_360P;  // 2
VideoQuality.Video_180P;  // 1
VideoQuality.Video_90P;   // 0
```